A job board uses Claude to tidy up thousands of postings in bulk. The developer's import code knows two cases, worked and failed, and a few postings end up with no text and no log entry.

Results from Claude's Message Batches API have four possible values in `result.result.type`: `succeeded`, `errored`, `canceled` and `expired`. Code that covers only the first two skips the rest silently. An `expired` request should be resubmitted. A TypeScript SDK loop that covers all four:

```typescript
for await (const result of await client.messages.batches.results(
  messageBatch.id,
)) {
  switch (result.result.type) {
    case "succeeded":
      console.log(`[${result.custom_id}] Done`);
      break;
    case "errored":
      console.log(`[${result.custom_id}] Failed`);
      break;
    case "canceled":
      console.log(`[${result.custom_id}] Canceled`);
      break;
    case "expired":
      console.log(`[${result.custom_id}] Expired - resubmit`);
      break;
  }
}
```

The `custom_id`, set when the batch was created, identifies which posting to send again.